**Installing on Linux with the system's own package manager**

A site reliability engineer looks after a mix of machines: Debian servers, a Fedora laptop, some RHEL hosts and small Alpine systems. She prefers that software arrive through each distribution's package manager and is reluctant to pipe a downloaded script into a shell.

Claude Code supports that preference. In addition to the native install, Homebrew and WinGet, it can be installed with apt, dnf or apk on Debian, Fedora, RHEL and Alpine. The native install remains the recommended method, and the package managers are an alternative to it.

Whichever route she takes, the same check confirms that the installation worked:

```bash
claude --version
```

The output is a version number followed by `(Claude Code)`.